Information flows both ways when an organization running Claude Managed Agents first signs up for your MCP server. You provide the scopes to request, an `aud_tenant` identifier for each account if customers can have several, and a means of deciding what their agents are allowed to do. They provide their issuer URL, which you receive over an identity-confirming channel, check, and save in full with their account or accounts. Done once per customer, this is how you trust a customer issuer for workload authorization grants (beta, by request).